**Where's the list of Claude models that work with EFS on Agent Platform? Also, same steps if we later want to offer it to our own customers?**

Google publishes both the supported models and the enrollment steps for Enterprise Frontier Safeguards (EFS), which is in beta on Google Cloud's Agent Platform. Look in Google's EFS documentation:

https://docs.cloud.google.com/gemini-enterprise-agent-platform/models/partner-models/claude/enterprise-frontier-safeguards

The steps are not the same for your second case. A platform that offers EFS to its own customers follows a separate procedure, the Google Cloud setup steps for platforms, in place of the regular one. For your own use of EFS, you also contact your Anthropic account team, which provides access and the setup guide.